**The `precondition` argument of `memories.update()` in Python**

`precondition` makes `client.beta.memory_stores.memories.update()` conditional when editing a memory in a Claude Managed Agents memory store (beta). It is a dictionary with two keys: `type`, set to `"content_sha256"`, and `content_sha256`, set to the hash found on the memory object that was read (`mem` below). The new `content` is saved only if the stored hash still matches. After a mismatch, read the memory again and retry.

```python
client.beta.memory_stores.memories.update(
    memory_id=mem.id,
    memory_store_id=store.id,
    content="CORRECTED: Always use 2-space indentation.",
    precondition={"type": "content_sha256", "content_sha256": mem.content_sha256},
)
```